A developer building a desktop coding app has two controls in her toolbar: an effort picker and a toggle for a special mode. Flipping the toggle used to jump the picker to its `xhigh` level, so she wrote code to resync them.

The mode is Ultracode in the Claude Agent SDK for TypeScript, turned on with:

```ts
applyFlagSettings({ ultracode: true })
```

Version 0.3.284 changed this call to keep the current effort level instead of switching to `xhigh`. It also changed the reverse case: an `effortLevel` that changes the level without `ultracode` turns Ultracode off.

The same version added two fields to `getSettings()`. `applied.ultracodeAvailable` says whether this session can run Ultracode, so she can disable the toggle. `applied.ultracodeRequested` says whether it is requested, independent of whether it is in effect.